**`longPrompt` in `modelPricing`**

`longPrompt` is an object that sets Haiku 5.5's long-prompt rates in Claude Code's managed `modelPricing` setting. Add it to the Haiku 5.5 row under `overrides`, the map of per-model rates. It contains `abovePromptTokens: 100000` along with `input`, `output`, `cacheRead`, `cacheWrite5m`, and `cacheWrite1h`. Claude Code v2.1.334 or later is required. The rates in this fragment are placeholders to replace with your own:

```json
"longPrompt": {
  "abovePromptTokens": 100000,
  "input": 1,
  "output": 1,
  "cacheRead": 1,
  "cacheWrite5m": 1,
  "cacheWrite1h": 1
}
```